**`vault_ids` on `client.beta.sessions.create`**

`vault_ids` attaches vaults to a new Claude Managed Agents session. A vault is a per-user container of credentials, such as a token for a Model Context Protocol (MCP) server. The same Python SDK call also takes an environment ID, an agent reference with its ID and version, and a title, so the environment is created first. Below, `client` is an `Anthropic()` client, and `agent` and `vault` are objects created earlier.

```python
env = client.beta.environments.create(
    name="cookbook-operate-env",
    config={"type": "cloud", "networking": {"type": "unrestricted"}},
)
session = client.beta.sessions.create(
    environment_id=env.id,
    agent={"type": "agent", "id": agent.id, "version": agent.version},
    vault_ids=[vault.id],
    title="Operate demo",
)
```